**Q: Zoom Video SDK, Windows, C++. App crashes on session leave after viewing a screen share. Cause?**

Check whether you still hold share subscriptions. The Zoom plugin's Windows screen share guide (anthropics/knowledge-work-plugins) lists not unsubscribing as the cause of a crash on session leave. The fix is to call `unSubscribeWithView` before cleanup: iterate over the share subscriptions you have been tracking and unsubscribe each one. In the guide's example, each tracked entry stores its `IZoomVideoSDKShareAction*` as `action`, and `onSessionLeave()` calls this cleanup method:

```cpp
void CleanupAllShares() {
    for (auto& sub : activeSubscriptions_) {
        if (sub.isSubscribed && sub.action) {
            IZoomVideoSDKCanvas* canvas = sub.action->getShareCanvas();
            if (canvas) {
                canvas->unSubscribeWithView(mainShareWindow_);
            }
        }
    }
    activeSubscriptions_.clear();
}
```

Here `mainShareWindow_` is the window handle that the shares were subscribed to.